Before asking Claude about a particular case, a user may need to see which cases are in their workspace. Bringing up that list so that the user can select a case for a question is something the SuperLawyer MCP server does. The server belongs to SuperLawyer, the Korean law plugin from Law&Company in the Claude marketplace, and a SuperLawyer account is needed to use it.